Before a prompt goes to production, running it on a range of real-world inputs can help build confidence that it is good enough, Anthropic says. One way to do that is to keep track of tests by hand in spreadsheets or in code. Since Anthropic's July 9, 2024 announcement, developers have had the option of doing this testing inside the Anthropic Console, using a feature called Evaluate.